Exactly two messages join the history between a Claude API response with several tool calls and the follow-up request: Claude's own turn, then one user turn holding every result. The follow-up passes the same `tools` again. In this Python SDK code, `response` is the first reply, `messages` and `tools` are what produced it, and `execute` is an application-defined function that runs a tool.

```python
tool_results = [
    {"type": "tool_result", "tool_use_id": tool_use.id, "content": execute(tool_use)}
    for tool_use in response.content
    if tool_use.type == "tool_use"
]

messages.append({"role": "assistant", "content": response.content})
messages.append({"role": "user", "content": tool_results})

final_response = client.messages.create(
    model="claude-opus-5-6", max_tokens=1024, messages=messages, tools=tools
)
```

This sequence is the manual pattern for parallel tool use.